Raymond Verbeke, Strategy Lead at Hebbia, described what investment analysts value in the company's Claude-powered platform for knowledge work. In Anthropic's case study of Hebbia he noted: "Investment analysts who leverage Hebbia love that they no longer need to become prompt engineers thanks to Hebbia's ability to translate natural language into the most performant prompts."